**Q: With forty applicants, am I going to be clicking approve forty times? Or does Claude send some without asking?**

Neither. The hiring-screener skill in Anthropic's Small Business plugin tells Claude to show the owner every candidate message and every calendar invite before it sends, with no exceptions and no batching past the owner's eyes. To keep that manageable, messages are grouped with counts, so approving forty is one decision. The skill's example:

```
Ready to send, pending your yes:
  3 interview invites — Marcus R., Dana W., Priya S. (times below)
  2 holds — through Aug 8 — Luis T., Ana G.
  31 declines — Alvarez, Brennan, Cho, Deng, Ferro, … (full list below)
  4 question emails — the "cannot assess" group — Kim, Osei, Vance, Whitlock

Want to read any of them before I send?
```